Some people who keep their finances in PocketSmith don't want Claude ever to change that data. For them, PocketSmith offers a read-only version of its Claude connector. It is available alongside the full-access version, which can also modify data, for example by creating or deleting transactions, and which appears in the Claude marketplace under the name PocketSmith Complete Access.